`waits for an open run` can appear in the log of a self-hosted Claude Managed Agents server while an unfinished risk detection check is blocking new ones. This happens when the server crashes during a check. The interrupted check clears 20 hours after it started, and the remedy is to wait for that. Turning risk detection off and on doesn't clear it.